**Our on-call wiki needs a "further reading" line for slow Claude API requests. I assumed Anthropic had nothing official, only community blog posts. True?**

Not true: Anthropic publishes a cookbook on the subject. Its title is "Latency optimization on the Claude API", and the address is https://platform.claude.com/cookbook/latency-optimization-latency-optimization. The words `latency-optimization` appear twice at the end of that URL, so copy it whole.

On the wiki, consider adding one caution next to the link. Every workload differs, so a change someone reads about counts as a win only after a measurement shows that the wait fell and your project's eval (its test of answer quality) shows that quality held, both on your own workload.